A ski resort's guest-messaging bot runs on the Claude API, and its developer pages the on-call engineer whenever a record of an Anthropic staff view shows up. One page arrives on Wednesday for a view that happened on Monday, and he suspects his pipeline is stuck.

The pipeline may be fine. Access Transparency delivers `anthropic_access` events to the Compliance API Activity Feed within 2 business days of the human access they record, so the feed is not a real-time alerting channel. In each event, `accessed_at` is when the view occurred and `created_at` is when Anthropic recorded it.

He should give SIEM alert rules and scheduled exports a lookback window matching those 2 business days. If he polls by `created_at` window, consecutive windows should overlap by at least 2 business days, since an event can become visible that long after its `created_at`.